**`docker compose up --build -d` when normal retention goes back in**

```
docker compose up --build -d
```

This command applies the usual workspace retention value again after a self-hosted Claude Managed Agents restore, and doing so stops the sandboxes that are running. Run it in the Compose directory of the release that runs at that time, from a terminal without `ANTHROPIC_API_KEY`, `ANTHROPIC_AUTH_TOKEN`, `ANTHROPIC_BASE_URL`, or `CMA_SANDBOX_WORKSPACE_KEEP` set, and with `COMPOSE_FILE` exported if the stack uses it. On Kubernetes, run `helm upgrade` for the sandbox chart from the top directory of that release's archive, using its values files.